**Two routes to OpenTelemetry traces on Claude Platform**

*A teammate says "just turn on OTel for Claude," but I keep seeing two different setups mentioned. Which page sorts out the difference?*

Both setups are real. Claude Platform supports OpenTelemetry tracing in two forms, called SDK tracing and API tracing. The page that compares them is the OpenTelemetry overview, at `https://platform.claude.com/docs/en/manage-claude/opentelemetry.md`, which sets out what each form covers. That same overview describes the content modes and their limits, shows example traces, and states the token counting rules. Read the coverage comparison before you pick a form, then look at the example traces to see what you can expect.